Tomás builds a terminal assistant in Rust for a bike-rental shop. He wants to show staff how many bookings a search found, and his workaround is counting lines in the text that the MCP server returns. The count breaks whenever the wording changes.

A Model Context Protocol tool result has a field suited to this: `structured_content`, data that the client application can use directly. The Rust client in the "Build an MCP client" tutorial (docs version 2026-07-28) demonstrates it by printing the item count when the value is an array:

```rust
if let Some(Value::Array(items)) = &tool_result.structured_content {
    final_text.push(format!("[{name} returned {} items]", items.len()));
}
```

The note goes into `final_text`, the output shown to the user. Nothing is added when the field is missing or holds something other than an array.